**I want to try Claude Models on Google Cloud (Anthropic managed). What do I do before I can send anything?**

Set up your account first, then make your first request. Claude Models on Google Cloud (Anthropic managed) is the offering in which Anthropic operates the Claude API and you reach it through your Google Cloud project. In the Google Cloud console, it appears as the option labeled **Anthropic managed**. This offering uses a new Anthropic organization for your project and is billed through Google Cloud Marketplace.

With account setup finished, your first request goes to `claude.googleapis.com`. The URL includes your workspace ID and ends in a Claude API path such as `.../invoke/v1/messages`. The request format matches the Claude API, with `model` in the request body and an `anthropic-version` header.